Before a startup's first line of production code is requested from Claude Code, the founder should have done research, carried out customer discovery, analyzed competitors and honestly weighed evidence that counts against the idea. The reasoning is that succeeding as a startup in 2026 takes the discipline to hold off building until evidence supports it. Anthropic gives this advice in its guide "The Founder's Playbook: Building an AI-Native Startup", which calls this period of work the Idea stage.